**Checking an event's `Type` in C# SDK v13**

*With the enum gone, how do I test for an agent message? Do my `Match` calls need rewriting too?*

Compare against the string. In C# SDK v13 (Claude API version `2026-10-21`), a required `Type` property with one possible value is a `JsonElement`, so you read it with `GetString()`. For the beta Managed Agents message event:

```csharp
// Before
if (message.Type.Value() == BetaManagedAgentsAgentMessageEventType.AgentMessage) { }

// After
if (message.Type.GetString() == "agent.message") { }
```

Your `Match` calls can stay. A union's `TryPick*`, `Switch`, and `Match` methods are unchanged and remain the way to distinguish its variants.